**Q: I always took it that the model I requested is the model that replied. Does that still hold with Claude's fallback middleware in place?**

Not necessarily. Client-side fallback is a beta SDK middleware that retries a refused request on the fallback models in your list, so the reply can come from a model other than the one you named in the request.

The response tells you what happened. Read its `model` field together with its `fallback` blocks; between them they show which models ran. If your dashboards or logs label each answer by model, take the label from the response and not from the request that you passed to `client.beta.messages.create`.